**After the code exchange in my Claude sign-in flow, I planned to send the access token somewhere to look up the user's profile. Which call do I make?**

You don't make one. Signing in with Claude, which is a Beta Service, doesn't use the access token. The person's details travel in the ID token, the signed JWT in the `id_token` field, so read them from there.

The token response still includes `access_token`, and that token expires after 1 hour. Alongside it you get `token_type` with the value `Bearer`, `expires_in` with the value `3600`, and `scope`, which lists the scopes that were granted. Endpoints, parameters, and behavior can change during the beta.